For an all-hands slide, a chief of staff wants the ten most-used Claude plugins. A colleague who prunes tooling wants the opposite list, the ones hardly anyone touches.

Both come from the Claude API endpoint `GET /v1/organizations/analytics/plugins`, using an API key with the `read:analytics` scope. The `order` parameter is `asc` or `desc` and applies to the `order_by` field, or to the default sort field, `plugin_name`, when `order_by` is omitted. It defaults to `asc` for that sort column and to `desc` when `order_by` names a metric, which gives a top-N ranking with no `order` needed:

```
GET /v1/organizations/analytics/plugins?date=2026-06-09&order_by=invocation_count&limit=10
```

Adding `order=asc` produces the colleague's least-used list. Sending `order` without `order_by` returns 400 if the request also has `group_by[]` or a filter on `product`, `rbac_group_id` or `user_id`.